A layout that overflows at 843px may have no single faulty rule behind it; the cause can be the combination of parent container widths, child element padding and font-size calculations. Tracking it down means dragging the viewport to the pixel of failure, checking elements and their computed styles, and following parent constraints down to children, then re-testing each fix at several widths. Anthropic's October 10, 2025 article "Build responsive web layouts" describes this routine, carried out in the browser dev tools' responsive design mode.